Before a C++ transcription bot authenticates or joins a Zoom meeting, the Meeting SDK for Linux is initialized. The partner-built Zoom plugin's "Transcription Bot (Linux)" guide for Claude includes `zoom_sdk.h` and `<glib.h>`, writes `USING_ZOOM_SDK_NAMESPACE`, and fills three fields of an `InitParam` structure:

```cpp
InitParam init_params;
init_params.strWebDomain = "https://zoom.us";
init_params.enableLogByDefault = true;
init_params.rawdataOpts.audioRawDataMemoryMode = ZoomSDKRawDataMemoryModeHeap;

SDKError err = InitSDK(init_params);
```

The structure is handed to `InitSDK(init_params)`, and the returned `SDKError` is compared against `SDKERR_SUCCESS`.